Tome's AI sales assistant, which is powered by Claude, gives sales reps three benefits according to Anthropic's case study of the company. It enables reps to save hours researching accounts daily. It helps them improve conversion rates for emails and calls. It also lets them generate more qualified pipeline, the set of potential deals that a sales team is working on.